The shared Linux server at a university astronomy lab gives graduate students no administrator rights. One of them is building a tool that summarizes telescope observation logs with the Claude API, and she would like to try calls from her shell before writing application code.

The Anthropic CLI, `ant`, fits this case. It exposes every Claude API resource as a shell subcommand, and its install script needs no sudo. The same line fetches the latest release on Linux, WSL and macOS:

```sh
curl -fsSL https://platform.claude.com/install/ant.sh | sh
```

When she goes home and works on her Mac, she can run that script again there. If she already manages the Mac's tools with Homebrew, she has a second option for macOS:

```sh
brew install anthropics/tap/ant
```